# How to Prepare Claude Duet Before Handing Off a Bigger Goal

Claude Duet, a proactive agent, can keep working toward a goal while you are away from your desk. These steps get it ready.

1. **Connect the apps you work in.** A goal usually depends on work spread over several places. Claude Duet can notice a change in one place and take the next step in another, across your connected apps, your Claude chats and projects, or websites and services in a browser.

2. **Review its access.** Look at which projects and sessions Claude Duet can reach.

3. **Turn on notifications.** Send your prompt only after apps are connected and notifications are on.

4. **Decide what it may do without you.** Tell Claude Duet once which steps it can take on its own. This instruction is called a standing rule, and it keeps work from sitting idle for want of a simple yes. Choose easily undone steps first, then add rules as you review its work.

5. **Know how approvals behave.** Claude Duet is designed to ask before important steps, although it won't always ask first. With a standing rule in place, it is still designed to check in before taking high-risk actions.

6. **Describe the result you want.** Do this even if you aren't sure the result is possible. With your apps connected, Claude Duet might create a file, schedule a meeting, or reason through an idea with you, according to what the work requires.

7. **Follow along from one thread.** The work can be tracked there even after you leave your desk.